**Decision guide: can this `/legal-clinic:draft` output leave the clinic?**

Use these questions on a document produced by the `/legal-clinic:draft` skill, which drafts law school clinic documents as part of Anthropic's claude-for-legal repository. A "no" at any point means the draft stays inside the clinic.

**Has the student chosen the approach?** The skill follows the most common approach for the document type and does not decide strategy or legal theory. The student decides whether that approach is right for this client, and the review checklist asks whether better arguments exist.

**Has the student finished the review checklist?** That means reading the entire draft and testing each fact against the client's actual documents, not just intake notes. Every [VERIFY] flag, marking an assertion to check, is resolved with research or struck. Every [FACT NEEDED] flag, marking a missing fact, is filled with verified information or its passage is removed. Caption, service and format are confirmed against current local rules, and the clinic's supervision step is completed.

**Has a licensed supervising attorney reviewed, edited and signed off?** The output warns that filing with a court or agency, or sending to a client or opposing party, has legal consequences for the client, and says: "Do not send or file this draft without supervisor approval."

**If every answer is yes,** the AI-assisted draft header can be stripped; it comes off only after the attorney's sign-off. The draft does not file itself, so the student files under clinic procedure.

The output ties these requirements to ABA Formal Opinion 512 (2024), which it cites as requiring competence, supervision and verification when generative AI is used. It describes the draft as designed for supervision and verification, not for trust without them.